**We do have Legacy ZDR, but I'm told our BAA doesn't depend on it. Can we treat ourselves as a non-ZDR customer for EFS?**

Only for half of the layout. With Legacy Zero Data Retention (ZDR) that your Business Associate Agreement (BAA) coverage doesn't rely on, workloads with protected health information (PHI) go in a separate organization with HIPAA readiness turned on, just as for a company without Legacy ZDR.

The EFS side differs. Enterprise Frontier Safeguards (EFS, in beta on Claude Platform) still has to run in a new organization, and you should contact your Anthropic account team about it before accepting the terms. To verify what you were told, check what your BAA covers in the HIPAA Implementation Guide at https://trust.anthropic.com/resources.